A daily or weekly summary of activity, organized by topic and with decisions and action items highlighted, is one of the outputs that the Enterprise Search plugin in the Claude marketplace can produce. The plugin offers `/search` for querying all connected company tools at once, while the activity summary comes from a different command:

```
/digest
```